**Design note: the `agent_loop` function for tool evaluation**

`agent_loop(prompt, tools)` is the simplified agent in the Claude Cookbook notebook "Tool evaluation" (September 10, 2025), written with the Python `anthropic` SDK. It takes a task prompt and a list of tool definitions, and it returns the agent's final text along with measurements of tool use.

The conversation starts as one user message. Each request to the API has the same shape, where `model` is `"claude-sonnet-4-6"` and `EVALUATION_PROMPT` is the notebook's system prompt:

```python
response = client.messages.create(
    model=model,
    max_tokens=4096,
    system=EVALUATION_PROMPT,
    messages=messages,
    tools=tools,
)
messages.append({"role": "assistant", "content": response.content})
```

The stop reason controls repetition. The condition `while response.stop_reason == "tool_use"` keeps the loop going, and each pass runs one tool, appends its result and sends another request.

The tool to run comes from the first `"tool_use"` block in `response.content`, picked with `next(...)`. Its output returns to the model in a `user` message whose content is a single `tool_result` block, carrying the request's `id` in `tool_use_id` and the output in `content`.

Dispatch is a shortcut: `eval(f"{tool_name}(**tool_use.input)")` calls the function by name. That choice is for demonstration only, and production code should use something safer, such as a dictionary of functions.

Measurement happens around each tool call, with `time.time()` read before and after. The results accumulate per tool in this structure:

```python
tool_metrics = {}  # {tool_name: {"count": N, "durations": [X1, X2, ...]}}
```

Once the stop reason changes, the function returns the text of the first text block in the last response, or `None` if no such block exists, together with `tool_metrics`.